In May 2024, the owner of a regional logistics company noticed that several dispatchers and account staff were each using Claude on their own. She wanted an option meant for a business, so that the group could get more done with the assistant, and asked her operations lead what Anthropic offered.

The answer at the time was the Claude Team plan. Anthropic's notice about the Consumer Terms of Service update that took effect on May 1, 2024 introduced the Team plan as new, and aimed it at businesses looking to raise their productivity by collaborating with Claude. That matched her goal better than Claude Pro, which the same notice named as an example of a consumer service. The notice gave the plan's purpose and audience only briefly, so the operations lead's takeaway was the name to look into: the Team plan.